A time window that ends before it starts is rejected when listing local sessions (sessions on users' machines) through the Compliance API on Claude Platform. Identical start and end values pass only when the filters are `created_at.gte` and `created_at.lte`; any pairing that uses `created_at.gt` or `created_at.lt` needs a later end. Messages include `created_at.lt must be strictly after created_at.gte.` and `created_at.lte must be at or after created_at.gte.`, each a 400 `invalid_request_error`. Move the upper bound later or drop a bound, then call `GET /v1/compliance/apps/sessions/local` again.